No plugin should be packaged while structural errors remain, so Claude checks it first, after listing what was built and inviting changes from the user. The check normally runs through `claude plugin validate <path-to-plugin-json>`. Inside Cowork, or anywhere else that command is missing, a manual check takes its place, with passes and failures reported as the CLI validator would report them. This procedure belongs to Phase 5 (Review & Package) of the create-cowork-plugin skill in Anthropic's knowledge-work-plugins repository.